# How to check your Claude for Government usage

Claude for Government tracks your allowance in a 5-hour window and a 7-day window. These steps show how much of each you have used and when each resets.

1. **Open the figures.** Sign in to the web portal in your browser and select the **Usage** tab. With Claude Desktop 4.23118.0 or later, **Settings > Usage** works too: under **Your usage limits**, the row **Current session** is the 5-hour window and the row **Weekly limit · All models** is the 7-day window.
2. **Read the text under each window's label on the Usage page.** "Resets …" tells you that the window is running. "Starts when a message is sent" tells you that no window is running.
3. **Refresh before you trust the numbers.** An open Usage page does not update by itself. Select the refresh icon beside **Last updated** to load current figures.

If you see "No seat tier assigned", you have not been given a seat yet. A seat tier is the allowance package that an administrator assigns, and without one there is no allowance to display and you cannot message Claude. Ask your organization owner to assign you a seat.

Claude Desktop 19.56994.0 or later also alerts you as you work. A warning shows above the message box in Chat, Cowork and Code soon after you pass 90% of the 5-hour limit or 75% of the weekly limit, and the 5-hour warning can come as early as 75%. On reaching a limit, the app names it and gives its reset time. A large task can carry you to a limit before any warning shows. The warnings track your personal limits only, not your organization's credit balance or spend cap.